An estimate of about 750k words per 1M tokens holds only for Claude models that predate Claude Opus 4.7. Applying it to a newer model overstates how much text fits, because the up-to-date figures are roughly 555k words, or 2.5M Unicode characters, per 1M tokens. The change comes from the current tokenizer, which Anthropic introduced with Claude Opus 4.7. Both word counts are approximations.